**Q: I'm new to Claude Cowork at my company, and "Allow for all tasks" is grayed out on a connector tool. Does that mean I can't use the tool?**

You can still use it. That option is grayed out when your organization's Cowork setting called Allow "Always allow" for connector tools is off, which is its default state. The setting covers write-capable connector tools. While it's off, those tools work in Claude Cowork, but you approve them for each task instead of once for all tasks. On Claude Enterprise plans, a custom role grant doesn't override this, even one set to "Always allow," because the setting is an organization-level one that has to be turned on separately.